**Hi! First week with the Anthropic Python SDK. I uploaded a few things yesterday and lost track of them. How can I see what's stored in the Claude Files API?**

Create a client and call the list method:

```python
client = anthropic.Anthropic()
files = client.files.list()
print(files)
```

The result is ordered with the newest files first, so your most recent uploads appear at the top. Keep in mind that this call returns the first page only, and a page holds up to 20 files by default. With a handful of uploads, that single page covers everything. Once the collection grows past one page, use the auto-pagination helpers that the SDK provides to reach the later pages.